A fallback from Claude Fable 5.2 or Claude Mythos 5.2 to an older model gives a 200 response in both `prefix_mismatch_behavior` modes, `"error"` and `"drop_block"`, but the older model answers without the earlier reasoning. Claude Opus 5.5, Claude Fable 5.1 and refusal-fallback models are all affected, because nothing released before those two models can read their thinking blocks. On the Claude API, the reason attached to each dropped block is `model_binding_mismatch`.